**Adding a file to a memory store from my own code**

*Hi! I've made a memory store for my Claude Managed Agents project and want to drop in a small preferences file from a Python script. What do I call, and how do I say where it goes?*

Call `memories.create`, which is addressed by path: you name the location, and a memory (one text file) is created there. The store ID goes first as a positional argument, followed by `path` and `content`:

```python
mem = client.beta.memory_stores.memories.create(
    store.id,
    path="/preferences/formatting.md",
    content="Always use tabs, not spaces.",
)
```

The returned object's `mem.id` is the `mem_...` ID that later updates use. An already occupied path produces a `409`. Memory stores are in public beta, and the Python SDK adds the `agent-memory-2026-07-22` header for you.